ABA Formal Opinion 512 (2024), Model Rules 1.1, 1.4, 1.6 and 5.3, and any AI guidance from the relevant state bar are the authorities against which a law school clinic is asked to check its consent and disclosure practices for AI-assisted work. The clinic must also choose whether clients are told about AI use and in what way, then write that choice down. This precondition for real client matters appears in the README of Anthropic's Claude for Law School Clinics plugin.